A GitHub assistant built on Claude Managed Agents may need both the platform's built-in tools and the tools of GitHub's MCP server. No choice between them is required, because one agent accepts both as separate entries of the same list. In Go, given an MCP server declared as `github` in `MCPServers`:

```go
Tools: []anthropic.BetaAgentNewParamsToolUnion{
    {OfAgentToolset20260401: &anthropic.BetaManagedAgentsAgentToolset20260401Params{
        Configs: []anthropic.BetaManagedAgentsAgentToolConfigParamsUnion{
            {OfWebSearch: &anthropic.BetaManagedAgentsWebSearchToolConfigParams{Enabled: anthropic.Bool(false)}},
        },
    }},
    {OfMCPToolset: &anthropic.BetaManagedAgentsMCPToolsetParams{MCPServerName: "github"}},
},
```

The first entry sets `OfAgentToolset20260401`, the second sets `OfMCPToolset`, and the list is the `Tools` field of the beta `anthropic.BetaAgentNewParams`.